**Taskrabbit Booking Assistance: An Overview**

Taskrabbit Booking Assistance is a listing on the Claude marketplace, found at claude.com/marketplace/plugins/taskrabbit. Its tagline reads "Find & book local Taskrabbit services near you." The product is a Taskrabbit MCP connector, which here means an addition to Claude that lets it check whether a Taskrabbit service is available in the user's location and what that service costs there.

According to the listing, the interaction follows a sequence that depends on one condition: the service has to be available. When it is, Claude guides the user through scoping questions. These are questions meant to establish what the user needs, and the listing gives room count and space type as examples, along with other relevant details. After the scoping questions, Claude surfaces local pricing, which the listing describes as accurate, and then connects the user with a booking link.

The listing names three capabilities among those that are currently supported. The first is availability checks. The second is location-based pricing. The third is scoping conversations. These apply across Taskrabbit's range of home services.

Location matters at two points in this design. Availability is checked for the place where the user is, and the price that Claude surfaces is a local one. The booking link comes last, after the user's needs have been scoped and the pricing has been shown.